**I assume the Claude Code Base Action's advice about GitHub secrets covers more than the Anthropic API key, like our access tokens too. Is that correct?**

That is correct. The README of the Claude Code Base Action (`anthropics/claude-code-base-action`) says its rule, to keep values in GitHub Actions secrets and never commit them to the repository, applies to all sensitive values. It names API keys, access tokens and credentials. So a token used in the workflow deserves the same handling as the key referenced by `${{ secrets.ANTHROPIC_API_KEY }}`. The README adds a second recommendation on top of that one: always use short-lived tokens when possible.